`platform-efs-attestation-2026-11-05` is the beta that a platform adds to a user profile create request so that the same call also marks the customer as eligible for Enterprise Frontier Safeguards (EFS). The request must include `policy_attestations` too. That field appears as `policyAttestations` in the Java and PHP SDKs and as `PolicyAttestations` in the C# and Go SDKs. When working through an SDK or the CLI on Claude Platform, the platform calls the beta create method and passes this beta.